**Worked example: man-days and new prices in the Plintify plugin**

Plintify is a Claude marketplace plugin, listed on claude.com, for the craft of Italian construction documentation. It produces documents in the style and format of the party that issues them. Two of its skills, `cronoprogramma` and `nuovi-prezzi`, build a result out of more basic figures.

**Man-days for the schedule.** A cronoprogramma is a works schedule. Plintify's `cronoprogramma` skill prepares one as a designer or contractor would, deriving durations from labour. The plugin's listing gives the formula in Italian:

```
uomini-giorno = importo × incidenza ÷ costo giornaliero dell'operaio
```

In English, man-days equal the amount times the labour incidence, divided by the worker's daily cost. The figures that follow are invented for illustration. Suppose an activity has an amount of 100,000, a labour incidence of 30% and a worker's daily cost of 250. Multiplying 100,000 by 0.30 gives 30,000 of labour, and dividing 30,000 by 250 gives 120 man-days. The activity's duration is then derived from that count.

**A price set during the works.** Suppose a new price has to be set while the same works are in progress, the phase called in corso d'opera. This is the subject of the `nuovi-prezzi` skill. Its analysis of each new price involves these elements:

- the elementary prices, with their source;
- the overheads, or spese generali;
- the profit, or utile;
- the discount, or ribasso, if there is one.

Beyond the analysis, the skill covers drafting the verbale di concordamento, the agreement report.